**Q: What's the pdf-lib sequence for opening an existing PDF, adding a page and writing it back out?**

The pdf skill reference in the research agent of anthropics/claude-agent-sdk-demos shows the sequence with pdf-lib, a JavaScript PDF library:

```javascript
import { PDFDocument } from 'pdf-lib';
import fs from 'fs';

async function manipulatePDF() {
    const existingPdfBytes = fs.readFileSync('input.pdf');
    const pdfDoc = await PDFDocument.load(existingPdfBytes);
    const pageCount = pdfDoc.getPageCount();
    console.log(`Document has ${pageCount} pages`);
    const newPage = pdfDoc.addPage([600, 400]);
    newPage.drawText('Added by pdf-lib', { x: 100, y: 300, size: 16 });
    const pdfBytes = await pdfDoc.save();
    fs.writeFileSync('modified.pdf', pdfBytes);
}
```

`fs.readFileSync` reads the file and `PDFDocument.load` opens it. `getPageCount()` reports the number of pages, `addPage([600, 400])` adds a new one, and `drawText` writes on it. `save()` returns the bytes, so `fs.writeFileSync` is the call that puts them on disk.